`thinking` blocks in a Claude API response carry a summary of how Claude reached a ticket classification when the request sets `thinking: {"type": "adaptive", "display": "summarized"}`. In the Anthropic Python SDK, with `client` as an `anthropic.Anthropic()` instance and `classification_prompt` as the routing prompt:

```python
message = client.messages.create(
    model="claude-haiku-5-5",
    max_tokens=2048,
    thinking={"type": "adaptive", "display": "summarized"},
    messages=[{"role": "user", "content": classification_prompt}],
)
thinking_blocks = [block for block in message.content if block.type == "thinking"]
```

The list can be empty, since Claude can skip thinking on a simple ticket.